When a security team starts using Claude from a second cloud account, its existing approval can cover that account too. Linking is the required action: the account gets connected, in the Verification Portal, to the Anthropic organization that already holds the approval, and nobody fills out another application. On two platforms, Amazon Bedrock and Google Cloud Agent Platform, linking alone isn't enough, and the team also switches on its access tier for that account. This is how Anthropic's Cyber Verification Program (CVP) handles cloud accounts added later.